Support tickets at a bike-share company get labeled by Claude Haiku 4.5. The developer wonders whether the newer Claude Haiku 5.5 would carry a higher price per token.

Its rates are lower at every prompt size. Claude Haiku 4.5 charges, per million tokens (MTok), $1 for base input, $5 for output, $1.25 to write a prompt prefix to the 5-minute prompt cache, $2 to write to the 1-hour cache, and $0.10 for cache hits and refreshes. For prompts up to 100,000 tokens, Claude Haiku 5.5 charges one-tenth of each figure, such as $0.10 input and $0.50 output. Above 100,000 tokens it charges half, such as $0.50 input and $2.50 output.

Short tickets fall in the cheaper tier. Token counts need measuring again, though: Claude 4.7 and later models use a newer tokenizer that yields approximately 30% more tokens for the same text.